Three Fable versions, three Mythos versions, three Opus versions and one Sonnet version have automatic context summarization listed on Claude Models on Google Cloud (Google managed) and Microsoft Foundry (hosted on Anthropic), yet not on the Azure-hosted Foundry variant. Fable and Mythos each contribute 5, 5.1 and 5.2; the rest are Claude Opus 4.6, 4.7 and 5.6, plus Claude Sonnet 4.6. These ten are the models missing from threshold compaction (Messages API, beta) on Microsoft Foundry (hosted on Azure).